**`chatTabEnabled`, `chatAdvancedFileAnalysisEnabled`, and `coworkTabEnabled` under Unified Claude**

These three configuration keys have no effect in Claude Desktop on third-party platforms (3P) once the configuration sets `desktopHome`, and it makes no difference whether the value is `standard` or `off`. The app also disregards them while Unified Claude is on by default. Unified Claude is the single **Claude** tab that holds both quick chats and longer agentic tasks, and `desktopHome` is the key that turns it on (`standard`) or turns the Claude tab off (`off`). Every other setting keeps working, including `isClaudeCodeForDesktopEnabled`, the key that controls Code.